A developer at a game studio pushes Claude's Slack channel settings from a nightly job. One morning a support channel holds a different reply mode than the job wrote, although he had locked manual edits.

The cause is how Claude Tag read-only mode treats the changes it permits. The mode refuses some manual changes in claude.ai and Slack and allows others. An allowed change can replace a value set through the Claude Tag API (beta, Claude Enterprise organizations only), because the later change wins. Reply mode (`reply_mode`) is one of the allowed changes, so a teammate's edit after the nightly run overrode it.

With read-only mode off, the exposure is wider: people can replace any setting or any attachment of a Bundle, which is a set of instructions, repositories, plugins, credentials, and domains that gives Claude access.